A graduate student helping her mentor write a Phase 3 protocol had three loose pieces: a visit calendar, a paragraph on why the trial matters, and a list of known side effects. To place them, she opened FDA-Clinical-Protocol-Template.md from the clinical-trial-protocol skill in Anthropic's anthropics/healthcare repository.

Section 1, Protocol Summary, has three parts: 1.1 Synopsis, 1.2 Schema and 1.3 Schedule of Activities (SoA). The calendar fits the SoA.

Section 2, Introduction, holds 2.1 Study Rationale, 2.2 Background and 2.3 Risk/Benefit Assessment. Her paragraph on why the trial matters belongs in 2.1. The Risk/Benefit Assessment is divided further into 2.3.1 Known Potential Risks, 2.3.2 Known Potential Benefits, and 2.3.3 Assessment of Potential Risks and Benefits, so the side effects go in 2.3.1 and are weighed against benefits in 2.3.3.